**What does the investigation-open skill in claude-for-legal actually do?**

It opens a new internal investigation matter. The `investigation-open` skill belongs to the Employment Counsel plugin (`employment-legal`) in Anthropic's GitHub repository anthropics/claude-for-legal, and a run does three things: it takes intake on the matter, generates the sources checklist, and creates the persistent investigation log. You start it with `/employment-legal:investigation-open`. The plugin's README says that every output of the plugin is a draft for attorney review and not a legal conclusion, so a lawyer still reviews, verifies and decides on what the skill produces.